**What should `main.py` contain in a sandbox image that handles exactly one self-hosted Claude Managed Agents session?**

It needs an `EnvironmentWorker` that services the already-claimed work item, plus signal handling. In the Python SDK:

```python
import asyncio, contextlib, signal
from anthropic import AsyncAnthropic
from anthropic.lib.environments import EnvironmentWorker


async def main() -> None:
    async with AsyncAnthropic() as client:
        task = asyncio.create_task(EnvironmentWorker(client, workdir="/workspace").handle_item())
        loop = asyncio.get_running_loop()
        for signum in (signal.SIGINT, signal.SIGTERM):
            loop.add_signal_handler(signum, task.cancel)
        with contextlib.suppress(asyncio.CancelledError):
            await task


asyncio.run(main())
```

The client is opened with no credential because the worker authenticates with the per-session work secret. `handle_item()` takes no arguments here, since it reads the `ANTHROPIC_*` variables forwarded into the container, including `ANTHROPIC_WORK_SECRET`. Both signals cancel the task, which lets a stopped container still upload memory changes, and the suppressed `CancelledError` lets `main()` return afterwards.